Before releasing a quote request, a supply chain coordinator wants assurance that no internal number slipped into the text suppliers will read. The supplier-quote-request skill in Claude for Manufacturing runs an outbound document check for this. It reads the sendable block alone, the text between `=== SUPPLIER RFQ PACKAGE — SENDABLE ===` and `=== END ===`, apart from the internal notes.

The block is rejected if it holds any unit price, PO number or total from purchase-order history, any other supplier's name, a target price, or any rate value from an `MFG_*` variable or the plant profile. The rule follows *The outbound document check* in `shared/secret-config.md`. The cover emails to suppliers, and the chase and restatement drafts, go through the outbound check as well.